Wholesale orders reach a bakery by email, and a worker on an on-premise Kubernetes cluster turns them into bake lists. Its developer knows which pod to trust but still has to say which cluster vouches for it and what it becomes once accepted by the Claude API.

A Workload Identity Federation (WIF) federation rule holds those settings beside its `match` block:

```json
{
  "name": "onprem-inference",
  "issuer_id": "fdis_...",
  "match": {
    "subject_prefix": "system:serviceaccount:inference:inference-worker",
    "audience": "https://api.anthropic.com"
  },
  "target": {
    "type": "service_account",
    "service_account_id": "svac_..."
  },
  "workspace_id": "wrkspc_...",
  "oauth_scope": "workspace:developer",
  "token_lifetime_seconds": 3600
}
```

Here `issuer_id` names the federation issuer registered for the cluster, and `target` maps matching tokens to an Anthropic service account. The example also sets a `wrkspc_...` workspace, the scope `workspace:developer` and a token lifetime of 3600 seconds. The rule's own `fdrl_...` ID goes into the pod's `ANTHROPIC_FEDERATION_RULE_ID`.